**After switching on async tools in Claude Managed Agents, my deploy tool fired twice for one request. My client executes the IDs in each `requires_action` idle event. What went wrong?**

The same call showed up in more than one idle event. With async tools (beta), the agent keeps working while its tool calls run, and several `session.status_idle` events can list a call that is still open, including one you already started. A client built for sessions without async tools treats each list as fresh work and repeats the deploy.

Change the trigger: react to the call's own event, such as `agent.custom_tool_use`, when it arrives on the event stream. Then track which call IDs you have started so that each one runs exactly once, however many idle events mention it.